Every quarter, Dana, a Python developer at an investor newsletter, watches her PDF parser scramble the columns of earnings tables, and she retypes the numbers to work out year-over-year changes.

The Claude Cookbook recipe "Using Haiku as a sub-agent" (published March 13, 2024) addresses this case. Because table-heavy PDFs are hard to parse with traditional PDF parsers, it converts the pages to base64-encoded PNG images and passes them to Claude Haiku 5.5 sub-agents, the model calls that do the extraction. The sample output shows Markdown tables comparing the current quarter with the prior-year quarter, with $ Change and % Change columns, as in these lines from Apple's Q2 FY2023:

```markdown
| Segment | Q2 FY2023 | Q2 FY2022 | $ Change | % Change |
|---|---|---|---|---|
| **Americas** | $37,784 million | $40,882 million | $(3,098) million | (7.6%) |
```

That Q2 extraction also included six-month year-to-date tables.